`AgentMcpServerSpec` is the TypeScript Agent SDK type that specifies one MCP server for a subagent. It has two forms. A string names a server already configured at local, project or user scope. A record maps one server name to its config, whose type is `McpServerConfigForProcessTransport`, the union `McpStdioServerConfig | McpSSEServerConfig | McpHttpServerConfig | McpSdkServerConfig`.

```typescript
type AgentMcpServerSpec = string | Record<string, McpServerConfigForProcessTransport>;
```